**What to leave in place when tunnel setup is repeated**

`data/` on Docker Compose and the `mcp-tunnel` Secret on Helm and Argo CD must stay in place when setup runs again for a Claude Enterprise MCP tunnel. Either one can hold a certificate authority (CA) that is already on the tunnel, and setup keeps that CA. An install with another install name reads that name in place of `mcp-tunnel`.